`limited` networking is the Claude Managed Agents environment setting under which the environment's host list, `allowed_hosts`, governs the built-in web tools as well. When `web_fetch` is called with a URL whose host `allowed_hosts` does not match, it returns an error result. When `web_search` finds results on unmatched hosts, it leaves them out. If `allowed_hosts` contains no hosts at all, `web_fetch` returns no page and `web_search` returns no search result.